**`ccr_cross_session_message_accepted` (Compliance API activity)**

`ccr_cross_session_message_accepted` is an activity type in the Compliance API feed at `GET /v1/compliance/activities`. It records that a message sent from one of a user's Claude Code cloud sessions was accepted into another session that belongs to the same user and requires a trusted device. A cloud session has no device of its own. For that reason, the server checked that the sending session also requires a trusted device.